One app registration at a study-flashcard company now does two jobs. It lets students log in with their Claude accounts, and the team has added Linked billing to it. The release engineer has a launch checklist written for login alone and asks whether it's still the right one.

For testing and publishing, it isn't. When a Sign in with Claude OAuth app (a beta service) also offers Linked billing, follow the Linked billing instructions titled "Test and publish your app." Only a confidential client, an app whose back end authenticates with a signed JWT or a client secret, can add Linked billing.

The sign-in rules remain in force for the same app. For example, a new homepage hostname limits sign-in to test users until Anthropic approves it, so the engineer should keep those items on the checklist.